Workflow Builder for GoHighLevel is a Claude marketplace plugin that uses MakeBox tools, and its listing describes how those tools are covered. In its words, "One MakeBox plan covers all the tools and all MakeBox plugins for GoHighLevel." The tools in question are the more than 700 GoHighLevel actions the listing mentions, which reach beyond workflows into areas such as contacts, calendars and invoices.